A federation issuer, the registration of an OIDC identity provider in Workload Identity Federation for the Claude API, can back many federation rules, for instance one per team, namespace, or permission level. Anthropic performs no implicit search across them. The client puts the ID of the rule it wants (`fdrl_...`) in the exchange request, and Anthropic verifies the JWT against the match criteria of that rule.